**Can a Claude Code mod tell whether its notification was seen?**

It can't, because a terminal gives no report on whether it showed a notification. A mod can learn that the notification went out and through which channel, a value of the user's setting such as `kitty` or `terminal_bell`. The bell case deserves a check, since it makes a sound and shows neither the text nor the title. This information arrives as `{ isSent: true, channel }` from `$.ui.notify`. Its siblings `$.ui.status`, `$.ui.toast` and `$.ui.log` give no answer.